**Just added Sent to Claude. What should I even ask it?**

The Sent connector's marketplace listing suggests two sample prompts. In the first, you ask Claude to send a named template to a phone number on WhatsApp and then confirm delivery: "Send the `order_shipped` template to +14155550123 on WhatsApp, then check if it was delivered." The second is a compliance question about 10DLC, one of the SMS number types Sent covers: "What do I need to set up a 10DLC sender in the US?" Keep in mind when adapting the first prompt that messages sent through the connector go to real recipients.